**New to this: I downloaded the Enterprise Frontier Safeguards S3 setup file. Can I drop it into our existing infrastructure directory and deploy?**

Give it an empty folder. That instruction holds for both the CloudFormation and Terraform versions of the customer-owned storage file for Enterprise Frontier Safeguards (beta). With Terraform, the reason is concrete: it loads every `.tf` file in the folder, so your existing files would be picked up along with the setup file.

Before deploying, confirm which AWS account your terminal is using:

```bash
aws sts get-caller-identity
```

The output should show the account that will hold your bucket. Once it does, run the commands from the Claude Console's **Connect storage** dialog in that folder.